**Timeline: a solver's output from cleaning to revision in math-olympiad**

The math-olympiad skill (anthropics/claude-plugins-official) moves each competition proof through these stages after its solver agents return.

**Step 3, cleaning.** Claude extracts just the Method, Proof and Answer sections of each output. Thinking-block content, asides like "Actually wait..." or "Hmm", false starts and backtracking are all stripped, leaving the problem statement and the final argument.

**Step 4, attack.** A fresh verifier agent tries to break each cleaned solution.

**Step 5, vote.** Solutions are ranked by verdict and verifier confidence. Up to 5 fresh verifiers judge the top one, and it is confirmed by 4 HOLDS verdicts or refuted by 2 HOLE FOUND verdicts. The thresholds differ because, in the skill's view, a single flaky verifier should not sink a correct proof, whereas two independent dissents carry real signal.

**Step 6, revision.** If verification finds a hole, a reviser agent is launched with the cleaned solution and the verifier's hole report. It still has no access to the original thinking. When the hole is fundamental, meaning the approach doesn't work, the reviser says so and returns "Verdict: no confident solution" along with whatever partial progress remains. Any step it cannot fully close is marked inline:

```
[GAP: specific description of what remains]
```

These markers sit in the proof text and not in a separate list, which makes them greppable and shows the next reviser exactly where to look.

**After revision.** The skill allows up to 3 revise cycles, and the vote is then re-run on the revised proof.